**Q: Is there any final check in the Brand Voice plugin before output is finished, and what does it look at?**

The quality-assurance agent fills that role in the Brand Voice plugin from the Claude marketplace. It validates against brand standards, and it covers two kinds of material: content and the brand guidelines themselves. Its description says to use the agent before finalizing output, to check four things: compliance, consistency, completeness and open question coverage. It is one of the five agents that the plugin includes.